**Archiving a Managed Agents session with an open workflow run**

Archiving a Claude Managed Agents (beta) session has two possible results while a workflow run is open. The request might return a 400 error, even when the session's status is `idle`, or it might succeed and end the run. A session can be `idle` with a run still open, so the status alone is not enough. Before archiving, send a `user.message` event that asks the agent to stop its runs, or wait until each run has ended. Then archive once the session is `idle`.